**SessionStart hooks and source `"fork"`**

SessionStart hooks in the Claude Agent SDK for TypeScript report a source value describing how the session began. Version 0.3.214 changed that value for forks: a session that begins as a fork started reporting `"fork"` instead of `"resume"`. A hook written for earlier versions that expected `"resume"` for forked sessions receives `"fork"` in that case after the upgrade.